**Asking for 80 words when the real ceiling is 100**

If advice must stay near 100 words, ask for about 80. A word limit written in a prompt is a soft constraint that the advisor model may exceed, and requesting roughly 80 percent of the actual ceiling leaves room for that. Put the request in the user message, speaking to the advisor:

```text
(Advisor: please keep your guidance under 80 words. I need a focused starting point, not a comprehensive plan.)
```

That location was the most effective in Anthropic's tests of the advisor tool (`advisor_20260301`, Claude API beta), where an executor model consults a stronger model. Adding the prefix once and keeping it is enough.